**Interrupted halfway by a fire drill**

Yuki was midway through connecting a Google Cloud project for a library-catalog search tool when the building alarm went off. Back at her desk, she considers asking a fellow admin to pick it up, but he reports seeing no sign that anyone started.

Both views are accurate. On the **Linked accounts** page of Claude Platform's Verification Portal, Yuki's project shows **Waiting for verification**, which means that it isn't linked yet. Until verification succeeds, the attempt is saved only in her browser, so other admins see the account as not linked.

To finish, Yuki returns to the browser where she began, opens the account from the **Linked accounts** page, and clicks **Continue verification**.